Fast mode's status is not the same everywhere. This faster inference configuration for Claude is offered on select models only, and it is either available or in research preview depending on three things: the model, the platform and the API (Messages API or Managed Agents). Claude Opus 5.5 illustrates the platform dependence. It has fast mode on the Claude API, but it is not listed for fast mode on Claude Models on Google Cloud (Google managed). Claude Opus 5 illustrates the status difference, since its fast mode is a research preview on the Claude API.